**After an update, computer use in Claude Code on my Mac started refusing some actions, and once it quit waiting for a slow app to open. What changed?**

Both behaviors match changes in Claude Code 2.1.329. The release updated computer use on macOS to newer safety rules, and under those rules some actions are refused and some apps have less access than before.

It also put a time limit on launching apps. Computer use on macOS now gives up on an app launch that has not finished after 30 seconds.